**Scite in the Claude marketplace: an overview**

Scite is a research-oriented listing in the Claude marketplace, found at claude.com/marketplace/plugins/scite. Its tagline reads "Evidence-based answers grounded in research," and the page offers an "Add to Claude" option for anyone who wants to bring it into Claude.

The listing describes Scite as delivering answers grounded in peer-reviewed research that users can verify. Verification rests on the sources attached to each response. Scite states that every response is backed by real scientific sources, and that the accompanying citations show how a study has been treated by other researchers. Three kinds of treatment are named: a study may have been supported, disputed, or contextualized by later work.

Scite also describes a mechanism working out of view. According to its listing, a proprietary citation-based ranking model runs behind the scenes and prioritizes trustworthy, validated research. The stated aim of that ranking is to help users "move beyond claims to evidence." The model is described as Scite's own; the listing calls it proprietary.

On the technical side, the Scite marketplace page names a single tool, `search_literature`.